**Q: Claude Tag Bundle repo update: if I omit the read-only list, it stays as it was, correct?**

Correct. Update Bundle Repositories, a beta organization endpoint in the Claude API (`POST /v1/organizations/claude_tag/bundles/{bundle_id}/repositories`), works with two lists of GitHub repositories: those the Bundle grants Claude write access to, and those it grants read-only access to. A list that you leave out of the request is unchanged.

Sending null is a different matter from leaving the list out. Null clears the list, and so does an empty list. To change only the write-access repositories, send that list and omit the read-only list entirely.